Suppose a team wants Claude in Slack to lay out reports as tables, check in before posting long messages, keep quiet in a thread until it is tagged, or post a digest of open threads each morning at 9. None of this needs an admin. Any member of the channel can say so to Claude Tag in plain words, and the change is kept. A member who wants proof that it stuck asks Claude what it remembers about the channel, then fixes any mistake. The place these changes are saved is called channel memory.